Declaring a shared type once, above a list of alternatives, looks tidy and gets a 400 error from Claude structured outputs (JSON outputs and tools with `strict: true`):

```json
{
  "type": "string",
  "anyOf": [{ "format": "ipv4" }, { "format": "ipv6" }]
}
```

A `properties` keyword in that position fails the same way, while a `title` or `description` annotation causes no trouble. The fault lies in `type` occupying the same schema object as `anyOf`. On Claude 5.5 and earlier models, some rules and limits are different.